Claims under the 340B drug program are an example of an industry edge case: a generalist AI medical billing tool breaks on them, and a specialist tool handles them with dedicated logic. Anthropic's Founder's Playbook uses this illustration to argue for externalizing a founder's domain knowledge with Claude so that such cases get built into the product. For turning practitioners' common frustrations into prompt refinements, validation logic or an MCP integration with a niche industry system, the playbook names Claude Code.